Pulling data from 8 to 12 systems, consolidating it by hand in business intelligence tools, running scenarios, building a deck, and presenting to the client added up to 5 to 7 working days for a complex multi-channel account. Senior planners handling multi-market accounts gave 40 to 60 percent of each week to data assembly, report building, and hypothesis stress-testing. Anthropic's case study gives this as the situation before Claude at JAKALA's Activation business, the unit responsible for media, campaign, and engagement delivery.